An open-source subtitle-polishing utility is about to be published, and its author wants each user to bring a Claude credential without editing any C# source. His draft prompts for a key, saves it to a text file, and loads it on startup.

The Anthropic C# SDK can take its settings from the environment. Constructing the client with no arguments is all the code required:

```csharp
using Anthropic;

AnthropicClient client = new();
```

Three environment variables configure that client. `ANTHROPIC_API_KEY` supplies the `ApiKey` property, `ANTHROPIC_AUTH_TOKEN` supplies `AuthToken`, and `ANTHROPIC_BASE_URL` supplies `BaseUrl`.

A user with a Developer API key sets `ANTHROPIC_API_KEY` before running the utility, while someone holding an access token sets `ANTHROPIC_AUTH_TOKEN`. The base URL variable can stay unset, because `BaseUrl` defaults to `"https://api.anthropic.com"`.